**`thinking` is allowed on a fallback entry, so why is `between_tools` refused?**

*Experienced with the Claude API, new to server-side fallback. My entry sets its own `thinking` with type `between_tools`.*

That one type is off limits on an entry. Under the server-side fallback beta (`server-side-fallback-2026-07-01`), entries in `fallbacks` name models to try after a refusal and may include `thinking`, but the type `between_tools` there yields a 400 `invalid_request_error`:

```text
fallbacks.{index}.thinking: `thinking.type` "between_tools" cannot be set on a fallback entry; set it on the top-level `thinking` instead
```

Either move `between_tools` to the request's top-level `thinking`, or choose a different thinking type for the entry.